**Q: I'm new to all this and honestly just want an agent that's hosted somewhere. Should I follow the Kubernetes guide in the Claude Agent SDK hosting cookbook?**

Probably not. The Kubernetes guide (Tier 3) in the anthropics/claude-cookbooks hosting cookbook advises anyone who just wants a hosted agent without running infrastructure to use Anthropic's managed option. The guide is written for teams that need the agent on their own Kubernetes cluster, and it names three typical reasons: regulated environments, an existing platform, and custom networking. If you haven't picked a hosting tier yet, it suggests starting with the cookbook's hosting overview, which covers when a managed option is the better fit.